For months, Mei has kept Claude Code working in her terminal with her own provider settings and an `apiKeyHelper`. One Monday every prompt is refused, and her settings seem to have no effect.

Her insurance company manages Claude Code from the Enterprise Admin Console, and its gateway uses the `broker` sign-in flow, the operating system's Microsoft Entra sign-in, which Claude Code can't use. An administrator has just turned on **Allow Claude Code to sign in with the browser instead of the Entra broker**. With that switch on, the gateway or Amazon Bedrock proxy replaces a signed-in developer's own provider settings and `apiKeyHelper` the next time Claude Code starts. Prompts are refused until the developer does two things. Mei approves the gateway's address, then signs in through the browser with this command:

```
/login
```